A study coordinator wrote two paragraphs weighing harms against gains and placed them directly under one main heading. Her supervisor sent the draft back, asking her to move them.

The reason lies in the layout of the FDA clinical protocol template shipped with the clinical-trial-protocol skill in Anthropic's anthropics/healthcare repository. Under Section 2.3 Risk/Benefit Assessment, it says: "No text is to be entered in this section; rather it should be included under the relevant subheadings below." The discussion of known risks and benefits to human participants, if any, goes into three subsections: 2.3.1 Known Potential Risks, 2.3.2 Known Potential Benefits, and 2.3.3 Assessment of Potential Risks and Benefits.

She therefore leaves 2.3 empty, puts her material on harms in 2.3.1, puts the possible gains in 2.3.2, and moves the weighing of the two into 2.3.3.